The `/v1/messages` endpoint with the `web_fetch` tool is the applicable endpoint for the data handling terms of Claude's web fetch tool, which retrieves webpages and PDF documents. Those terms are two statuses. Zero data retention (ZDR) is Eligible, with restrictions on Covered Models and with `web_fetch_20260209` and later versions not eligible for Legacy ZDR or EFS ZDR by default. HIPAA is Not eligible.